# Approving or blocking one skill at a time in Claude Code

Suppose Claude should run a `commit` skill without a prompt, run `review-pr` with any arguments, and never run `deploy`. Claude Code handles this through permission rules: allow `Skill(commit)` and `Skill(review-pr *)`, and deny `Skill(deploy *)`. The allow entries only remove the prompt, and Claude can still invoke skills that no allow rule mentions. In general, an exact match is written `Skill(name)`, while a prefix match that accepts any arguments is written `Skill(name *)`.